**What the name `agent_toolset_20260401` tells a developer in Claude Managed Agents**

The type name `agent_toolset_20260401` identifies the prebuilt Claude Agent tools in Claude Managed Agents, and its `_20260401` suffix marks a version. The toolset is a static resource: the tools inside a given version are not altered in place. When the underlying tools change, a new toolset version is created, so a configuration that names `agent_toolset_20260401` always refers to a known set of tools.

That set has eight members. One executes commands: `bash` runs bash commands in a shell session. Three handle files on the local filesystem: `read` opens a file, `write` writes a file, and `edit` changes a file by string replacement. Two search locally: `glob` does fast file pattern matching with glob patterns, and `grep` searches text with regex patterns. The last two reach outward: `web_fetch` retrieves content from a URL, and `web_search` searches the web for information.

The `read` tool is broader than its name suggests. Besides text, it opens images, PDFs and Jupyter notebooks from the local filesystem.

Naming the toolset with no other fields turns on every member:

```json
{ "type": "agent_toolset_20260401" }
```

An agent given this entry in its `tools` array has all eight tools, and that includes `web_search` and `web_fetch`. To keep the web tools off, the entry has to disable them explicitly in `configs`, the list of per-tool overrides, with items such as `{ "name": "web_search", "enabled": false }` and `{ "name": "web_fetch", "enabled": false }`.